**Q: My understanding is that the sql-queries skill in Anthropic's data plugin only helps with writing new queries from scratch. Is that all it does?**

No, its stated scope is wider. The sql-queries skill, in the data plugin of Anthropic's knowledge-work-plugins repository, is described as being for four jobs: writing queries, optimizing slow SQL, translating between dialects, and building complex analytical queries with CTEs (common table expressions), window functions or aggregations. To support that work it carries a dialect reference covering date/time syntax, string functions and performance tips. The dialects include PostgreSQL (with Aurora, RDS, Supabase and Neon grouped under it), Snowflake, BigQuery and Amazon Redshift, among others.